An internal log-cleanup utility at a radio station should let Claude run commands and modify text files. Autocomplete offers the Java developer two lists of tool classes that look much alike, and she can't tell which list suits her call.

The Claude API Java SDK splits its tool classes by endpoint. Classes named `Tool*` are non-beta and come from `com.anthropic.models.messages`; the bash tool `ToolBash20250124` and the text editor tool `ToolTextEditor20250728` are two examples. Classes named `BetaTool*` come from `com.anthropic.models.beta.messages` and serve `client.beta().messages()`.

Her utility calls `client.messages()`, so she imports the unprefixed pair:

```java
import com.anthropic.models.messages.ToolBash20250124;
import com.anthropic.models.messages.ToolTextEditor20250728;
```

Should the utility move to `client.beta().messages()` later, its tool classes would need to come from the `BetaTool*` family in the beta package, along with that package's `MessageCreateParams`.